Rahul ported his team's Claude agent from TypeScript to Python and copied the isolation settings across. On a freshly provisioned server the job finished normally, and only later did he spot a warning on stderr: the commands had run with no isolation at all.

The two Agent SDKs have different defaults here. In the Python Agent SDK, when an enabled sandbox fails its startup check, commands run unsandboxed by default, with a warning on stderr. In the TypeScript SDK, `failIfUnavailable` defaults to `true`. To make the Python version stop, Rahul sets the key himself:

```python
from claude_agent_sdk import ClaudeAgentOptions

options = ClaudeAgentOptions(
    sandbox={"enabled": True, "failIfUnavailable": True}
)
```

With that setting, `query()` raises a `ResultError` when the startup check fails. He should also review the server, since the sandbox depends on platform support and on Linux needs tools like `bubblewrap` and `socat`.